Telling a nonexistent model apart from a real but unavailable one is not possible from a Claude API error response, since both cases produce the same reply. A developer who cannot use a model is not told whether it exists, so the error alone cannot separate a misspelled ID from missing access. That shared reply is a 404 `not_found_error` whose message begins with `model: <id>`.